A support engineer named Leila copied a long stack trace from a customer ticket and pasted it into the Claude Code prompt. The trace vanished, and in its place sat one short tag:

```
[Pasted text #1 +120 lines]
```

Thinking the paste had failed, she deleted the tag and started feeding in the trace two lines at a time.

She didn't need to. Claude Code collapses a paste into a placeholder like this whenever it is longer than 800 characters or longer than three lines, so that the input box remains usable. On submit, the full content behind the placeholder is still sent. Leila can paste the whole trace, type her question next to the tag, and press Enter. For very large inputs, such as entire files or long logs, saving the content to a file and asking Claude to read it works better than pasting.